**Short calls succeed, long ones vanish: a network symptom in Java**

Brief Claude API requests from a Java application may work reliably on a network where lengthy ones end in a failure or timeout with nothing received from Anthropic. One possible cause is a network that drops connections once they have sat idle for a while. The combination to look for in Anthropic Java SDK code is a large `maxTokens` value on a request that does not stream. Streaming is the recommended way to run such long requests.